**I retrieved two of our agents in Claude Managed Agents and their `multiagent` types don't match. Is one of them corrupted?**

Probably not. If one says `coordinator`, that is the older type, which an existing agent can still have. The shape for a CreateAgent body in Managed Agents (beta, header `managed-agents-2026-04-01`) is `multiagent_20261001`. It has three optional members, `workflows`, `subagents` and `advisor`, and each one is a small object that says `{"type": "enabled"}` or `{"type": "disabled"}`:

```json
"multiagent": {
  "type": "multiagent_20261001",
  "workflows": { "type": "enabled" },
  "subagents": { "type": "disabled" },
  "advisor": { "type": "disabled" }
}
```

Code that reads agent definitions should check `type` first, since either value can appear on agents you already have. An enabled `advisor` also needs a `model`.